**Get Skill Version on Microsoft Foundry**

Get Skill Version, which retrieves one version of a skill in Claude's beta Skills API, is called on Microsoft Foundry through the Foundry resource's own host under `services.ai.azure.com`. The path begins with an `/anthropic` prefix before `/v1/skills`, and the Foundry key is sent in a header named `api-key`.

```bash
curl https://$ANTHROPIC_FOUNDRY_RESOURCE.services.ai.azure.com/anthropic/v1/skills/$SKILL_ID/versions/$VERSION \
    -H 'anthropic-version: 2026-10-21' \
    -H "api-key: $ANTHROPIC_FOUNDRY_API_KEY"
```